A bike-rental app has a function in its backend that extends a booking. The developer wants an agent to trigger it during a customer conversation while the logic keeps running in her own application.

Custom tools in Claude Managed Agents fit this: the application handles the call and returns the result. The exchange happens through events:

1. The agent emits an `agent.custom_tool_use` event when it wants the booking extended.
2. The application reads the event's `evaluated_permission`.
3. If the call is allowed, the application runs the booking function.
4. It sends the outcome back as a `user.custom_tool_result` event.

The permission check comes before execution, so her handler should look at `evaluated_permission` first and run the function only for an allowed call. Unlike MCP tools, which Anthropic's orchestration layer runs, this tool executes in her code.